**`credential_limit_exceeded` and `domain_limit_exceeded`: shared and separate fixes**

`credential_limit_exceeded` and `domain_limit_exceeded` both clear once you delete an item of the kind that filled the Bundle: a credential for the first, a domain entry for the second. Each Claude Tag API code also has its own alternative. For `credential_limit_exceeded`, use another Bundle. For `domain_limit_exceeded`, add the host to an existing entry that has the action, ports, methods, and paths you want. Domain entries allow or block hosts. The Claude Tag API is a beta for Claude Enterprise organizations only, and both errors have status `400`.